To hand an agent source code on a Kubernetes or Docker Compose deployment of self-hosted Claude Managed Agents, attach Git repositories to its session. To collect what it produces, have the agent run `git push` or upload the files. One further mechanism covers both directions, attaching files to a session on the way in and downloading the session's outputs on the way out: the Files API.